Remaining pages are fetched automatically as a program reads results from Claude Platform's beta Usage and Cost Analytics API through the Anthropic SDK, and the `ant` CLI does likewise. A Python loop over `client.beta.organization.analytics.usage.list(...)` therefore continues past row 10 when more rows exist, even if the call asked for pages of 10. The argument that asked for them, `limit=10`, controls only how many rows one page holds.